**A hook's `"decision": "block"` output**

`"decision": "block"` is output that a Claude Code hook can print to block a call. Claude Code 2.1.326 (November 16, 2026) changed this decision to hold in more cases than it had before. The release came with a warning for existing setups: a hook that always prints this output may start blocking calls after the update.